The SAP HANA CLI plugin for Claude Code needs SAP HANA connection credentials, which the user configures after installing it. The plugin checks `default-env.json`, `.env` and other standard sources for them. As an alternative, the user can set up the connection interactively with this command:

```
npx hana-cli connect
```

With credentials in place, the user asks Claude questions about the database in natural language.